A university lecturer is preparing a seminar on international finance and wants to tell students, in one slide, which kinds of work a Claude add-on for currency data is set up to handle. He needs the list of components and a rough division of labour.

The FXMacroData plugin for Claude comes with three skills, each a named component with a description of what it is used for. Their names are fxmacrodata, macro-evidence and research-provenance. The first directs Claude to FXMacroData tools for subjects such as currency pairs, inflation and release calendars. The second is for researching macro releases and currency drivers with explicit source evidence. The third preserves source, revision and publication-time evidence. His slide can therefore carry three lines, one per skill, under the plugin's name.